Why stop at 29 minutes rather than 30 or 60? On Claude Models on Google Cloud (Anthropic managed), a request can end after 30 minutes, and a Resumable Messages (beta) request that ends that way returns no resumption token for continuing the turn. A shorter limit on the API's working time makes the request finish first with `stop_reason: "server_timeout"`, which can be resumed if it has a token. The control for this is the top-level `server_timeout_minutes` field, set anywhere from 15 to 29 and sent with the `resumption-2026-10-08` beta header:

```json
{
  "server_timeout_minutes": 29
}
```